**"Always call a function" stops working**

In a meal-planning app, every reply must end in an action such as saving a recipe or updating the grocery list. The developer guaranteed this by making Claude call a function on each turn:

```json
{"tool_choice": {"type": "any"}}
```

For the save step, the code named the function with `{"type": "tool", "name": "save_recipe"}`. After a move to Claude Fable 5.2, both kinds of request return a 400 `invalid_request_error`.

Both settings are forced tool use, which Claude Fable 5.2 doesn't support in the Messages API. The request should use this instead:

```json
{"tool_choice": {"type": "auto"}}
```

Where the aim was schema-valid JSON, add `strict: true` with strict tool use, or use JSON outputs. Neither is available for Claude Fable 5.2 in an organization with customer-managed encryption keys, where the app must validate tool input in its own code.